A veterinary clinic's appointment bot is due for a pre-launch review. It calls Claude Sonnet 5.6 through Amazon Bedrock, and the reviewer skips the endpoint check, believing that such limits concern only the Fable and Mythos models.

Sonnet needs the check too. Claude Sonnet 5.6 and Claude Opus 5.6 are on Bedrock's `bedrock-runtime` endpoint only, unless Anthropic's docs add Mantle. That puts them on the same endpoint as Claude Fable 5.2 and Claude Mythos 5.2, so whatever the endpoint is missing matters for them as well.

The review should list every Claude feature that the bot's requests use and compare each one with the missing features on the `bedrock-runtime` documentation page. One item can be searched for straight away: a top-level `cache_control`, which turns on automatic prompt caching, returns a 400 on that endpoint and should be replaced with explicit breakpoints.